**Surely Claude-issued auth works with any connector, since Claude does the signing?**

It doesn't. The connector's provider has to support it, and the connected service must trust your organization's issuer URL. Claude-issued auth is the beta identity source in Enterprise-managed auth for Team and Enterprise plans, where Claude signs in current organization members without an identity provider. The beta includes Amplitude, Apollo.io, Atlassian, Datadog, Dropbox, Figma, Granola, HubSpot, Linear, Mixpanel, Notion, PagerDuty, Semrush and Supabase. Check that your connector appears among these before you plan a rollout around it.